**Deciding where to ask**

Noah, an operations coordinator, has two jobs for Claude in Slack today: a weekly signup chart his whole team will discuss, and a summary of planning notes in his own Drive. He isn't sure whether it matters where he types each request.

With Claude Tag it does. Channels suit shared work, so the chart goes in the team channel, where Claude acts as its own service accounts with the access an admin applied and usage bills to the organization.

One-to-one direct messages (DMs) suit personal tasks, or data a person would rather access under their own authenticated identity than under a shared channel credential. The notes go in a DM. With his Claude account connected, the session uses his personal connectors, reaches only what his accounts can, and bills to his seat. An Owner can turn off DMs for the whole organization.